# Worked example: a secret saved in Claude Code server-managed settings

An Owner of a Claude for Teams organization reviews the configuration under **Organization settings > Claude Code > Managed settings** in the claude.ai console. These are server-managed settings, which Claude Code clients fetch from Anthropic's servers. She finds that the configuration contains an internal token that shouldn't be there.

**Removing the token.** She deletes it from the configuration. The current version is now clean, but deletion doesn't erase the value: a secret removed from a server-managed configuration remains in that configuration's earlier versions.

**Rotating the token.** Because the old versions still hold it, she rotates the token so that the old value is no longer in use. Both steps are needed.

**Finding out how it got there.** Changes to server-managed settings are recorded as audit log events. There are two ways to get them, the compliance API and audit log export, and access is arranged through the organization's Anthropic account team. She contacts the account team.

**Reading the events.** Each audit event states what type of action took place, which account performed it and from which device, and it carries references to the values before and after the change. With those details she can identify the change that introduced the token, the account that made it and the device that was used. Her own removal is a settings change as well, so the same details describe it.